**Invoices & Payments for GoHighLevel: What the Plugin Contains**

Invoices & Payments for GoHighLevel is a MakeBox plugin listed in the Claude plugin marketplace. Its listing names five billing jobs. A user can see who owes them money in GoHighLevel and for how long, send invoices and payment reminders that they approve first, set up recurring invoices, check what was paid, and record payments made in cash or by bank.

The package has two kinds of parts. The first is a single connector named Makebox Ghl, which connects to mcp.makebox.ai. The second is a set of eight skills, each a named task whose description says when it should be used:

1. check-unpaid-invoices
2. more-gohighlevel-tools
3. record-payment
4. remind-about-invoices
5. review-payments
6. send-invoice
7. set-recurring-invoices
8. void-invoice

Seven of these names refer to invoices or payments. The exception is more-gohighlevel-tools, which points to the plugin's wider reach. According to the listing, the plugin is not limited to the billing work in its title, because the user gets all MakeBox tools for GoHighLevel. The listing counts these as more than 700 actions, spread across contacts, conversations, calendars, deals, workflows, emails, social posts, AI agents and more.